A data scientist wants a baseline: only the rule-based flags, with no model judgment applied, so he can compare them against his plan's current checks. The fraud-detection skill in Anthropic's Claude for Healthcare plugin lets him run what it calls the deterministic floor by itself. That floor is the Detect stage, whose 22 detectors make zero model calls.

From `skills/fraud-detection`, he runs:

```bash
node scripts/screen.js "$CLAUDE_HEALTHCARE_DATA/fraud-detection/data-cache/corpus.duckdb" 2026q3 medicaid
```

The script takes three arguments: the path to the claims database `corpus.duckdb`, the reference version (`2026q3` here) and the line of business (`medicaid` here). The result is written to the run directory as `$CLAUDE_HEALTHCARE_DATA/fraud-detection/out/run-*/referrals.json`. The variable `$CLAUDE_HEALTHCARE_DATA` names the parent data directory, which defaults to `~/.claude/data/healthcare`.